**Checking before I add it: the Keenable plugin for Claude is one connector plus two skills?**

Yes, that is correct. The Claude marketplace listing for Keenable shows three included items. One is a connector, itself named Keenable, which connects to api.keenable.ai. The other two are skills. The keenable-deep-research skill runs multi-source web research with Keenable and synthesizes a cited answer, while the keenable-web skill searches and reads the web with Keenable. Together they cover what the listing describes for the plugin as a whole: web search and clean page extraction through Keenable's hosted MCP server, with skills for everyday web research and cited multi-source research.